**Reading a streamed response in the Claude API TypeScript SDK**

Streaming delivers a response from Claude as a sequence of events while the model is still generating it. In the TypeScript SDK, `client.messages.stream()` opens such a request. It takes `model`, `max_tokens` and `messages`, and the object it returns is read with a `for await` loop, one event per pass.

```typescript
import Anthropic from "@anthropic-ai/sdk";

const client = new Anthropic();

const stream = client.messages.stream({
  model: "claude-opus-5-6",
  max_tokens: 64000,
  messages: [{ role: "user", content: "Write a story" }],
});

for await (const event of stream) {
  if (
    event.type === "content_block_delta" &&
    event.delta.type === "text_delta"
  ) {
    process.stdout.write(event.delta.text);
  }
}
```

The condition inside the loop has two halves. The first, on `event.type`, keeps only `content_block_delta` events, which carry increments of content. The second, on `event.delta.type`, narrows those to text. Each matching event holds its piece of the answer in `event.delta.text`, and `process.stdout.write` prints it.

The second check matters because deltas come in more than one kind, and each kind keeps its content in its own field. A `text_delta` uses `event.delta.text`, while a `thinking_delta` uses `event.delta.thinking`. The loop above ignores thinking deltas and prints only the answer.

Another event type, `content_block_start`, announces that a new content block is beginning. Its `event.content_block.type` names the kind of block, for example `"thinking"` or `"text"`. A program that wants to label its output can print a heading such as "[Thinking...]" or "[Response:]" at that moment, ahead of the deltas that fill the block.